**Design note: accounting for risk detection in a self-hosted deployment**

*Context.* Our team runs self-hosted Claude Managed Agents and plans to use risk detection, a feature whose checks review agent sessions. This note records where the charges will appear and which figures we will watch.

*Who sends the bill.* Every review that risk detection performs is a call to Claude Haiku 5.5. The call travels through the inference provider configured for our server, meaning the service our server uses to reach Claude models. That provider bills us for the calls, so risk detection charges belong with our inference provider account in the cost plan.

*Where the rates are published.* For the rates of Claude Haiku 5.5 on the Claude API, the reference is Model pricing. We will look up Claude Haiku 5.5 there specifically, because it is the model behind each review.

*What we can observe.* Administrators have a direct view of cost on the **Risk detection** page, which shows what the most recently completed check cost. The figure describes one check, the last one to finish. We will have an administrator read it regularly and log it in our cost tracker.

*The ceiling.* Checks stop once risk detection spend reaches $2,000 USD in a day. That amount is calculated at list prices, so our plan labels it "daily limit, at list prices" to keep its basis clear to anyone reading the budget later.